**I'm building a little terminal chat toy in Ruby and want that typewriter effect. Must I pick apart every stream event myself?**

No, a helper does it for you. In the Anthropic Ruby SDK, `anthropic.messages.stream(...)` exposes streaming helpers, which include accumulation and SDK-specific events. The one you want is `stream.text`, which yields only the text as it comes in from the Claude API:

```ruby
anthropic = Anthropic::Client.new
stream = anthropic.messages.stream(
  max_tokens: 1024,
  messages: [{role: :user, content: "Tell me a short joke"}],
  model: Anthropic::Model::CLAUDE_OPUS_5_6
)

stream.text.each do |text|
  print(text)
end
```

Using `print` here keeps the pieces running together without added line breaks. The model in this example is Claude Opus 5.6.